**Link and recurring payments**

Link, Stripe's digital wallet, can't be used by Claude Duet for recurring payments. This is one of its current limitations in Claude Duet, a research preview for Pro and Max plans in the US. Each purchase that Claude Duet does make with Link needs the user's approval of the amount in the Link app, and it is paid with a one-time card that works only for that purchase. A US payment method is required.